The Popcorn plugin for Claude has six tools for managing the account and the Popcorn Assistant, which is the assistant that makes calls, screens spam and takes messages for the user. The Claude marketplace listing names these tools as `pause_assistant`, `resume_assistant`, `get_assistant_status`, `get_assistant_stats`, `get_data_usage` and `list_numbers`. They sit in the same tool list as Popcorn's tools for placing and reviewing calls.